Was that `0` really in the Claude API response? The field alone can't tell you, because the Anthropic Go SDK uses plain value types in response structs, and a property that is absent, `null` or not successfully unmarshaled is left at its zero value. The answer lives in the struct's `JSON` metadata field, where the `.Valid()` method of the matching entry returns false in those cases and true otherwise.

```go
// Age is an illustrative int field on a response struct
if !res.JSON.Age.Valid() {
	fmt.Println("no usable age; res.Age is", res.Age) // 0
}
```